A data engineer notices that the plugins in her local coding sessions have stayed on the same versions since IT tightened the Claude app's configuration. She has started checking each one by hand for newer releases.

The cause is the `disableNonessentialTelemetry` key in Claude Desktop on third-party (3P). Its main job is to keep product analytics on the device, but when it is `true` it also stops the requests that Claude Code makes for Anthropic's list of plugins. Claude Code makes those requests for automatic plugin updates in local Code sessions, so those automatic updates stop.

There is one way around it on the user's side: automatic plugin updates continue if a user sets Claude Code's `FORCE_AUTOUPDATE_PLUGINS` variable. She can set that variable in place of her manual checks.